A start date, the manager the hire reports to, whether the job is office, remote or hybrid, and the employment type are grouped under Terms in offer drafts from Anthropic's `human-resources` plugin. Negotiation guidance (when needed), context on the compensation band, and any flags or considerations go under a separate heading, Notes for Hiring Manager. Both groupings belong to the Markdown template that the `/draft-offer` skill uses for its output.